**The `completions` capability in MCP**

`completions` is the capability that a Model Context Protocol (MCP) server declares when it supports completion, meaning autocompletion suggestions for the arguments of prompts and resource templates. Under the 2026-07-28 specification, a server that supports completions MUST declare it. The key is plural and sits inside the `capabilities` object, with an empty object as its value:

```json
{
  "capabilities": {
    "completions": {}
  }
}
```